While preparing a Claude Code plugin that connects to her lab's instruments, Hana names it `mcp-for-claude`. The validation command prints a line about the name, and she wonders whether she hit the rule that reserves names for Anthropic.

She hit the milder rule. `claude plugin validate` gives a warning, not an error, when `claude`, `anthropic`, or `anthropics` appears as a whole word somewhere the reserved-name error doesn't cover. The warning reads:

```text
Plugin name "<name>" reads as one of Anthropic's own
```

The error is a separate message, kept for names that start with `claude-`, `anthropic-`, `anthropics-`, or `cc-plugin-`, that equal `claude`, `anthropic`, `anthropics`, `claude-code`, or `claude-mods`, or that put `official` beside `claude` or `anthropic`. Hana can remove the warning by changing `name` in `plugin.json` to something without those words, such as `lab-instruments`.